A property-management firm wants its self-hosted Claude Managed Agents server to send risk detection alerts, the emails about high-risk sessions and paused agents. The IT administrator has two mail relays to choose from and asks what the agent server needs from them.

There are two requirements. First, the SMTP server must offer STARTTLS, which upgrades the connection to an encrypted one, with a certificate that the Managed Agents server trusts. A relay signed by the firm's own certificate authority can work, because the server can be set to trust that authority.

Second, the Managed Agents server must reach the SMTP server directly on port 587, unless another port is configured through `mail.port`. Port `465` is not an option: the server connects only with STARTTLS and doesn't start with that value. The administrator picks the relay that meets both conditions.